**Do designs and slide decks survive a Claude Desktop 3P export? I also want to keep sending comments to Claude on them.**

They move when both devices run Claude Desktop 18.19841.0 or later, but the comments on them don't move. In Claude Desktop on third-party (3P), the import brings in designs and slide decks only if your administrator has turned on Design and Slides, and you then find them under **Artifacts**. One step comes before commenting: to send a comment to Claude from an imported design's or deck's own page, first continue the imported chat or task that made that design or deck. If you need the existing comments on the new device, ask your administrator to copy your data instead.